**The fallback of covering a request yourself isn't universal**

Most apps that use Linked billing, the Claude Platform OAuth beta for charging Claude API requests to customers, can absorb the cost of a request that a customer can't be billed for. Certain organizations that pass API access on to their customers have no such option. Anthropic requires them to bill every model request to a linked user profile (a customer's record), which shuts out Claude Managed Agents, Message Batches, and whatever else can't bill a customer. An organization in this state is called *limited to billing customers*.